**`multiagent` in Create Agent (Claude Managed Agents)**

`multiagent` is the optional parameter that holds an agent's multiagent orchestration configuration in the Claude Managed Agents Create Agent request (`POST /v1/agents`, beta, requiring `managed-agents-2026-04-01` in the `anthropic-beta` header). It accepts an object of one of two types, `coordinator` or `multiagent_20261001`, and it can also be null. Anthropic's recommendation is to use `multiagent_20261001` instead of `coordinator`.

```json
{
  "multiagent": {"type": "multiagent_20261001"}
}
```